**A conversation about the cost limit per task in a Claude latency sweep**

Two engineers are speeding up a research agent on the Claude API by sweeping configurations (model, effort level and thinking setting together) over an eval. They have agreed a cost limit per task.

*Omar:* The agent calls subagents. Does the limit cover only the main model?

*Lena:* It covers the whole configuration. The subagents' model and effort form their own axis, searched the same way as the main model's, and their cost counts in the total.

*Omar:* Then is fast mode out if it costs more than the limit allows?

*Lena:* Not automatically. It becomes a fourth axis in three cases: the limit admits it, someone asked what it buys, or it is paired with a saving, say a smaller model, that could hold total cost per task within the limit. If no pairing looks promising, we list it as "not tried: above your cost limit" and give its price.

*Omar:* Suppose a configuration lands a little over the limit in the quick first pass on the task subset.

*Lena:* It loses its full pass only when it is over by more than the noise, the gap we measured between two runs of our current setup. The same caution applies elsewhere. We drop something for being under the quality bar by more than our preset margin, or for being slower than another by more than the noise with no better quality and no lower cost.

*Omar:* And after the survivors run the full eval, one winner?

*Lena:* Possibly more. We carry forward the best within the limit, the best at no more than today's cost when that differs, and anything tied with either.